An animal shelter network on the discounted Nonprofit Claude Team plan wants a chatbot that answers adoption questions. The volunteer building it has drawn up a spreadsheet that gives each staff member a separate API allowance, halved on the guess that a discount shrinks everything.

Both guesses are wrong. Team plans include monthly Claude API credits of $20 USD per Standard seat and $100 USD per Premium seat, and the discounted Team plans (Nonprofit and Scientists) receive those same per-seat amounts. The credits aren't held per person either: all seats feed one pooled monthly balance, which is capped at $500 USD.

With ten Standard seats and one Premium seat, the shelter gets $200 plus $100, a single $300 balance. A team with six Premium seats would compute $600 but receive $500, because of the cap.